**The file leave-register.yaml**

Employee leaves recorded through the employment-legal plugin, part of Anthropic's claude-for-legal repository, end up in one YAML file in the plugin's configuration folder: `~/.claude/plugins/config/claude-for-legal/employment-legal/leave-register.yaml`. Nobody has to set that file up in advance, because it gets created when a leave is logged and no register is found. The shape of each entry comes from the leave-tracker agent's register format. Writing those new entries is the job of the log-leave skill.